**Decision Guide: Dividing Work Between Humans and Agents, Following Outtake**

Michael Segner's "How Outtake built a cyber investigator on Claude," published by Anthropic on July 22, 2026 in the "How startups build with Claude" series, covers the Recon Agent, a long-running autonomous cyber investigator made with Claude Code and the Claude Agent SDK. Outtake's choices address three decisions.

**How much judgment should the agent hold, and when?** Outtake handed it over gradually across roughly four stages. The team became the expert first, prototyped in Claude Code, graduated to a production-grade harness with the Claude Agent SDK, and built a tight iteration loop driven by evals.

**Should behavior be scripted in advance?** Builders in the early days of agents did so, using hardcoded, deterministic, step-by-step paths to keep an agent from going off the rails. According to the article, a harness is now replacing those elaborate workflows. The term refers to a supportive environment made of memory, tools, skills, and guardrails.

**Who should build a tool the agent lacks?** At Outtake, another agent does. The Recon Agent may report after an investigation that it could have done better with some tool it did not have. A separate coding agent then writes that tool and builds a test scenario to try it. The human role comes only at the very end and consists of checking whether the investigation improved.

Jack Hayford, engineering lead for Outtake's agent platform, explained the arrangement: "We are the bottleneck, and when you build these long, complex agents, it's very important that the feedback loop be automated."